**Cache lifetime for delegated work**

Aiko runs data migrations in Claude Code and delegates much of the work to subagents, with long pauses between steps. She already changed the cache lifetime for her main chat and wants the same control over the delegated requests.

`subagentPromptCacheTtl` is the key for that. It sets how long the prompt cache holds requests Claude Code makes outside the main conversation: subagents, workflows, and Claude Code's own background and helper requests, such as compaction and session titles. It takes `"5m"` (five minutes) or `"1h"` (an hour).

```json
{
  "subagentPromptCacheTtl": "1h"
}
```

Any settings file accepts it: user, project, local, or managed. Claude Code v2.1.242 or later is required. The one-hour choice keeps the cache warm across longer breaks, and the API bills each cache write at a higher rate than at five minutes.